**Recovering from a missing primary model**

A Claude Code session whose primary model could not be found used to see each of its requests fail. From the May 27, 2026 release, version 2.1.152, the session instead moved to a substitute model for its remaining duration. This depended on a substitute having been configured, which was done with `--fallback-model`.